Two different follow-up requests can complete an advisor consultation that a Messages API response left unfinished. In the beta advisor tool, an executor model asks a higher-intelligence advisor model for guidance. If the executor invoked a client tool of yours in the same turn, your ordinary `tool_result` reply is enough, and the waiting advisor call executes first in that request. This case ends with `stop_reason: "tool_use"`. If the turn simply paused, resend with the assistant message appended as received, keeping the advisor tool and beta header the same. That case ends with `stop_reason: "pause_turn"`.